# Questions and answers: telemetry in Claude Desktop on 3P

**What does Claude Desktop on third-party (3P) send to Anthropic before anyone changes a setting?**
A small amount of operational telemetry goes out by default, consisting of crash reports and product analytics. Anthropic uses it to diagnose issues and improve the product. The app also looks for updates and retrieves the published model catalog, and during Code sessions Claude Code checks every fetched domain with Anthropic.

**Do product analytics contain prompts?**
No, they contain neither prompt nor response content. They record feature adoption, session counts, and UI interactions, along with Claude Code usage telemetry and the answer to the question for a new user.

**Could the name of a skill or plugin appear in them?**
Yes. Claude Code usage telemetry includes names such as those of skills and plugins. Setting the managed-configuration key `disableNonessentialTelemetry` to `true` turns product analytics off.

**If analytics hold no conversation content, does Anthropic ever receive conversations?**
That depends on the inference provider. Conversations are sent to Anthropic when the provider is the Claude API, Claude Platform on AWS, or Claude Models on Google Cloud (Anthropic managed). On Microsoft Foundry, the Claude models run in an Anthropic-operated service. With Google Cloud's Agent Platform or Amazon Bedrock, the cloud provider governs data handling at the inference endpoint.

**Can an organization keep a record for itself?**
Yes, through the OpenTelemetry export, which sends data to the organization's own collector for its own audit trail.

**Is that export on by default?**
No. Nothing is exported until the organization sets the connection up.